Claude Tag does not necessarily answer in every Slack group DM that includes it. Two things affect this. First, the membership of the group DM matters: who is in the conversation can change whether Claude replies. Second, admins have settings that stop Claude from answering in group DMs. When Claude Tag does work in a group DM, it uses its own service accounts and bills the organization.